**MCP Tasks**

MCP Tasks is an official Model Context Protocol (MCP) extension for long-running operations, kept in the `modelcontextprotocol/ext-tasks` repository. It provides asynchronous task execution with polling, mid-flight input and durable handles. The extension is in Beta, where real usage is welcome but any protocol change is still allowed. Its intended destination is Core, meaning promotion into the core MCP specification, and that destination may change during Beta.